**Q: Am I remembering correctly that Citations launched on the 3.5 models, both Sonnet and Haiku?**

Yes. Anthropic's announcement of Citations, dated June 23, 2025, named two models: "Citations is now available for the new Claude 3.5 Sonnet and Claude 3.5 Haiku." Citations is the API feature that lets Claude reference the exact sentences and passages of the source documents it uses for an answer. Note the wording for Sonnet, which specifies the "new" Claude 3.5 Sonnet. Those two models are the only ones that the announcement lists, and it pointed developers to Anthropic's documentation to start using the feature.